Two parts of Tomás's fitness-class web app, the lobby screen and the live class screen, each need to talk to Zoom, and he worries that setting things up twice will leave him with two competing connections objects. With the Zoom Video SDK for Web, that worry does not apply. The Zoom plugin's video-sdk skill, in Anthropic's knowledge-work-plugins repository, explains that the client is a singleton: however many times `createClient()` is called, it hands back the same instance.

```javascript
import ZoomVideo, { VideoQuality } from '@zoom/videosdk';

const client = ZoomVideo.createClient();
```

`ZoomVideo` is the default import from the `@zoom/videosdk` package, and `VideoQuality` comes in as a named import when it is needed. The skill describes `ZoomVideo.createClient()` as the entry point for the entire SDK, so Tomás begins there on both screens and receives one shared client.